The skill clarity-element-area-disambiguation comes with the Clarity Insights Skills - Automations.app plugin, listed on the Claude marketplace. It interprets element-based Microsoft Clarity click maps versus area maps. Its listing names four subjects for that comparison: tap-target hierarchy, nonlink clicks, overlapping components and competing CTAs (calls to action).